**What happens when a tool function raises**

An exception inside a function run by the Claude Python SDK tool runner leaves the loop running. The runner uses the error text as the tool result and carries on with the exchange between Claude and your tools. To locate such failures in an OpenTelemetry trace (a beta feature), look at the span for the function, such as `anthropic.custom_tool_use get_weather`. A failed execution shows status ERROR there, along with the attribute `error.type=tool_error`.